**Q: I added a `Bash(rm *)` deny rule in Claude Code, so file deletion from the shell is blocked now, correct?**

Not fully. Bash permission rules in Claude Code match the literal command string, not the underlying executable. Your `Bash(rm *)` deny rule therefore doesn't block `/bin/rm`, where the same program is called by its full path. It also doesn't block `find -delete`, which removes files through a different command.

To block commands like those, use a PreToolUse hook. Define it under the `"hooks"` key in `settings.json`, and write the tool name in its `matcher` as `Bash` with a capital letter, since matching is case-sensitive.